A solutions architect is filling in a design document for a Zoom event pipeline. Two cells are still empty: how long a connection can last before it times out, and how large a single message may be.

The Zoom plugin's WebSocket guide, in Anthropic's knowledge-work-plugins repository, gives no fixed number for either. For the connection timeout its limits table says "Varies (implement keep-alive)". Since the timeout cannot be counted on, the client should keep the connection alive itself, and the guide's own example does so by sending periodic pings. For message size the table says "Check Zoom docs for current limits", so the guide states no size limit and sends readers to Zoom's documentation. The architect writes "varies, keep-alive required" in the first cell and looks up the second in the Zoom docs.